Deniz runs a bicycle repair shop and wants to hand a supplier everything about a faulty batch of parts in one consistent format. What he has is a saved web page with the order details, a few photos of cracked brackets, and a plain text file of notes.

Each of those three inputs has a matching tool in the Avanquest PDF API Extension, an MCP server from the Claude marketplace that lets Claude Desktop use PDF tools through the Avanquest PDF API. The tool `html_to_pdf` turns HTML into a PDF, `img_to_pdf` does so for images, and `txt_to_pdf` handles text files. The listing describes conversion as running from PDF "to multiple formats and back", and these three tools are the ones that produce a PDF from another format.